After moving a warehouse company's video-inspection tool into a fresh solution, a build engineer found that the source files compiled but the final step failed with "Unresolved external symbol". The tool uses the Zoom Video SDK for Windows.

According to the troubleshooting guide in the partner-built Zoom plugin, part of the anthropics/knowledge-work-plugins repository, this error means that `sdk.lib` is not linked. The remedy is in the project's linker settings, where two entries are added:

- Additional Library Directories: `$(SolutionDir)SDK\lib`
- Additional Dependencies: `sdk.lib`

The first entry points the linker to the folder under the solution directory that holds the library, and the second names the library to link. The engineer adds both to the new project's linker settings and builds again.